`MessageCreateParamsSystem`, the union behind the `System` property in the Claude API C# SDK, accepts system prompt blocks through an implicit conversion. That conversion needs the concrete type `List<TextBlockParam>`. An array literal holding the same blocks will not convert, so the list type has to be written out when the blocks are constructed.

```csharp
System = new List<TextBlockParam> {
    new() { Text = longSystemPrompt },
},
```